**Q: Claude's reply has reasoning plus the query. How do I run just the SQL?**

Ask for the query inside `<sql>` tags and cut out the text between them. The Claude Cookbook's Text to SQL guide (Python, September 23, 2024) prompts Claude to put its reasoning in `<thought_process>` tags and the query in `<sql>` tags, then parses the response with string splits:

```python
result = generate_sql(prompt)
sql = result.split("<sql>")[1].split("</sql>")[0].strip()
query_result = run_sql(sql)
```

The first split keeps everything after the opening tag, the second keeps everything before the closing tag, and `strip()` removes surrounding whitespace. `generate_sql` and `run_sql` are the guide's own helper functions: one gets Claude's response to a prompt, and the other executes a query against the SQLite database.